**Skills support in the MCP TypeScript SDK**

The MCP TypeScript SDK, `@modelcontextprotocol/server` 2.5.0, can serve skills to Claude on a server's behalf. It declares the Skills extension, computes the file digests, and answers `skills/list`, `skills/get`, and `resources/read`. Serve with `createMcpHandler` or `serveStdio`. Avoid calling `server.connect()` with a Streamable HTTP or stdio transport: a server started that way refuses `server/discover`, the method whose response declares the extension, and Claude lists no skills.